# Code review: a configuration-change filter for the Claude Compliance API

This Python list supplies the `activity_types[]` values for `GET /v1/compliance/activities` in a dashboard of configuration changes.

```python
CONFIG_TYPES = [
    "inference_hooks_config_updated",
    "mcp_server_updated",
    "mcp_directory_server_created",  # server added to the org
    "marketplace_updated",
]
```

**The comment is wrong.** `mcp_directory_server_created` is a draft of the organization's MCP directory listing, alongside `mcp_directory_server_updated`, `mcp_directory_server_published` (an approved listing) and `mcp_directory_server_deleted`. Adding a server is `mcp_server_created`. Also include `mcp_server_deleted`, and `mcp_tool_policy_updated` for a tool permission restriction that is set or cleared.

**Auto-connect is missing.** Add `mcp_server_managed_auth_updated`, recorded when enterprise managed authorization (auto-connect) settings are set, changed or cleared, even while a server is being added or edited. Handle nulls on both sides: `previous_` fields are null when no settings existed before, as with every new server, and unprefixed fields are null when none remain.

**Inference hooks coverage is thin.** `inference_hooks_config_updated` covers creation and updates. Removal is `inference_hooks_config_deleted`, and a new request signing secret is `inference_hooks_signing_secret_generated`. These matter after the circuit breaker trips and suspends inspection. Normally inspection returns once the organization's endpoint gives Anthropic's test request a valid allow or deny answer, no sooner than 3 minutes after the trip, or when an administrator re-enables it. Saving the settings after the trip, even unchanged, or generating a secret ends automatic recovery, and only an administrator's re-enable restores inspection.

**Plugin marketplaces need more types.** Add `marketplace_created`, `marketplace_deleted`, `marketplace_manager_role_assigned` and `marketplace_manager_role_unassigned` (whether an RBAC custom role may manage one), plus `marketplace_webhook_provisioned` and `marketplace_webhook_deleted` for the GitHub push webhook.